**Getting rid of a claude.ai connector in Claude Code**

Two different actions apply to a connector (an MCP server on your claude.ai account) that you no longer want. To stop using it in Claude Code, disable the claude.ai connector. To take it off the account itself, open claude.ai/customize/connectors and remove it on that page. A Notion connector added with `claude mcp add --web notion https://mcp.notion.com/mcp`, for example, is removed on that claude.ai page, because connectors are out of reach for `claude mcp remove`.